`CallWithBearerToken` is covered by all five AWS managed policies for Claude Platform on AWS, though in three different ways. This route-less IAM action is what permits API key authentication. `AnthropicReadOnlyAccess`, `AnthropicInferenceAccess` and `AnthropicSelfHostedEnvironmentAccess` list it by name. `AnthropicLimitedAccess` picks it up because that policy contains all `AnthropicInferenceAccess` actions. `AnthropicFullAccess` grants it through the wildcard `aws-external-anthropic:*`, which applies to `Resource: "*"` as every managed policy does.